**The cross-check in estate-and-tax-brief**

estate-and-tax-brief, part of Anthropic's Claude for Financial Advisors plugin, compares a household's estate plan with account titling and beneficiaries as they appear on other systems. Those systems are the custodian, Schwab, and the portfolio and alternatives platforms Orion Connect, Addepar, CAIS and iCapital. The comparison surfaces three kinds of problem as prioritized flags for the advisor: unfunded trusts, titling mismatches and beneficiary gaps.